A treasury analyst wants to close a balance mismatch on a wallet holding ETH. She is unsure which value should identify the coin, and which fields identify the wallet.

The `tres-recon-gaps` skill in the TRES Finance plugin for Claude Code answers this in its mapping for `createPlug`, the mutation that creates a one-time plug for a reconciliation gap. The `assetIdentifier` argument normally comes from `asset.identifier`, but the skill uses `"native"` for native assets such as ETH or AVAX, so her plug passes `"native"`.

The other identifying arguments come from the gap row's `asset` and `belongsTo` objects. The `platform` argument is `asset.platform`, and `assetId` is the `asset.key` string, passed to an argument typed `ID!`. The wallet appears twice: `belongsToId` takes `belongsTo.id`, while `thirdPartyIdentifier` takes `belongsTo.identifier`, which is the wallet address.